Before committing to a Claude API agent for warranty claims, a startup founder wants a published example of how long an untuned tool-using agent takes and what it costs.

The Claude Cookbook's latency guide, published November 2, 2026, reported such a baseline. Claude Opus 5.5 at medium effort, with no latency levers, ran 154 insurance desk tasks three times. It scored 99.0% correct. Seconds per task were 6.1s at p50 and 11.3s at p90, and the wait to the first visible token was 0.56s at p50 and 0.70s at p90. An average task took 3.5 calls and 861 output tokens and cost $0.2512.

Those figures came from simulated tools with a fixed network time, so they isolate the model and exclude backend delays. Latency also changes with service conditions, so the founder should measure a baseline on his own tasks.